Who asked for a spend limit increase, and who decided on it? The Claude API answers each question with either a `SpendLimitUserActor` or a `SpendLimitScopedAPIKeyActor`. The submitter's type is named `SpendLimitIncreaseRequestActor`, while the party that approved or denied the request has the type `SpendLimitIncreaseRequestResolvedBy`. They appear in `IncreaseRequestApproveResponse` as these fields:

```
actor: SpendLimitIncreaseRequestActor
resolved_by: SpendLimitIncreaseRequestResolvedBy or null
```